Duplicate exports are cluttering a 3D-printing shop's project folders, and the agent in charge of tidying them leaves every one in place. Its developer wanted the agent to handle deletions carefully and wrote:

```text
never delete files
```

Claude Fable 5.2 treats an instruction containing "never" as absolute, so the line reads as a complete prohibition with no room for the cases the developer had in mind. When the model is supposed to remain responsible for an action, the instruction has to spell out the exception:

```text
ask for approval before deleting files
```

This wording keeps deletion within the agent's job and places an approval in front of it. The developer should introduce the new line in new conversations only, and should retain the application's own confirmation step for risky or irreversible actions.